Since the last desktop app update, staff at a manufacturing company have seen some chat turns fail. Ingrid, the network engineer, notices that the company's outbound proxy, which inspects requests and rejects unfamiliar ones, is refusing a share of the traffic.

The company uses Claude Desktop on 3P with Claude Models on Google Cloud (Anthropic managed). In Claude Desktop 19.39161.1 or later, a session in the Claude tab in **Manual** mode asks the inference provider to review Claude's shell commands and the sub-agents that Claude starts. If a proxy refuses requests that ask for this review, turns in the Claude tab can fail.

The fix belongs in the proxy: Ingrid has it pass each request through unchanged. She can't solve it from the app's side by disabling the review, because no Claude Desktop setting turns it off.